**Q: I have the ID of an RBAC role in my organization. How do I see which permissions it has from Go?**

In the Anthropic Go SDK (anthropic-sdk-go), call the beta method `client.Beta.Organization.RBACRoles.Permissions.List`. RBAC stands for role-based access control. The method takes a context, the role ID as a string, and a query of type `anthropic.BetaOrganizationRBACRolePermissionListParams`. It sends GET /v1/organizations/rbac_roles/{rbac_role_id}/permissions and returns a cursor-paginated page, `*pagination.PageCursor[anthropic.BetaRBACRolePermission]`, along with an error.

```go
var query anthropic.BetaOrganizationRBACRolePermissionListParams
page, err := client.Beta.Organization.RBACRoles.Permissions.List(ctx, rbacRoleID, query)
```

`List` is the only method on this Permissions resource, so it has no call for adding, changing or removing a role's permissions.